**Fewer output tokens, the same number of calls**

A 34% drop in output tokens with the call count unchanged explains a 17% saving that Anthropic recorded on tau2-bench retail, where a task went from $0.142 USD to $0.119 USD. The pass rate did not fall: 76.0% before the change compared with 77.8% across three confirming runs. The setting responsible was the effort level on Claude Opus 5, lowered from its default to `low` during a search by the Claude API skill's `hillclimb` command.